**Where the reservation is finished**

An office manager is arranging a walking tour for visiting colleagues. She has settled on a tour, a date and a time while working in Claude, and now wonders whether the purchase happens right there or somewhere else.

With the Civitatis plugin for Claude, booking has two stages. First she adds a session of the tour to her cart; add-to-cart is one of the plugin's tools. She then receives a secure checkout link.

The booking is completed on civitatis.com. Putting the session in the cart is therefore only the first step, and she still has to follow the link and finish checkout on the Civitatis website. She opens the link and completes the booking there before telling her colleagues that the tour is arranged.